While adding status updates to a slow report-building tool on an MCP server, a freelance developer assumes the handler's second argument hands her a small helper for pinging the client. She tries to pull a function called `notify` out of it and wonders what she should be calling.

According to the `apps-sdk-messages.md` reference in the `build-mcp-app` skill of the mcp-server-dev plugin (anthropics/claude-plugins-official), there is no `{ notify }` to destructure. The second argument, `extra`, is a `RequestHandlerExtra`, and progress goes through its `sendNotification` method. She keeps `extra` whole, reads the progress token that the client sent in the request's `_meta`, and sends against it when it is present:

```typescript
const token = extra._meta?.progressToken;
if (token !== undefined) {
  await extra.sendNotification({
    method: "notifications/progress",
    params: { progressToken: token, progress: i, total: steps.length, message: steps[i].name },
  });
}
```